**What you send and what comes back: toolset entries on the wire**

Developers who compare a create request with its response in Claude Managed Agents (beta) often notice a field they never sent. The field sits in `configs`, the array that adjusts individual tools in the built-in toolset `agent_toolset_20260401`.

A request can identify a tool by `name` alone:

```json
{ "name": "web_fetch", "enabled": false }
```

It can also add `type`, which takes the same value:

```json
{ "type": "web_fetch", "name": "web_fetch", "enabled": false }
```

Both are valid. The server works out `type` from `name`, so any request whose entries set only `name`, `enabled` and `permission_policy` is accepted with or without it. Responses are stricter in shape and include `type` every time.

The field has a role in the SDKs. Each `configs` entry is typed as a union, meaning a type made of alternatives, with one member for every built-in tool. The value of `type` is the discriminator that tells the members apart. In an SDK that takes typed values in place of plain dictionaries or hashes, the array's element type is that union, and you build each entry from the member type of the tool it configures. In C# and Go the fields are written `Configs`, `Name` and `Type`. None of this typing alters the JSON that an entry serializes to.

Some tools accept settings that others lack. The `web_search` and `web_fetch` entries go beyond `enabled` and `permission_policy`: they also take domain lists for controlling reachable sites, a cap on how much fetched content is returned, and a search location for localized results. These two tools are unavailable on Amazon Bedrock.